**Q: What exactly does a pattern in `deniedPluginMcpServers` match? Can I drop the `https://` or use a server name?**

Keep the scheme and use URLs. Entries of this Claude Desktop on 3P key (third-party deployments, version 2.16120.0 and later) have a required `serverUrl` string with `*` wildcards, naming the remote MCP servers that plugins cannot connect:

```json
{"serverUrl": "https://*.example.com/*"}
```

That example does not match `http://` addresses, `wss://` addresses, or `example.com` itself. The two shortcuts you mention fail in opposite directions. A pattern with no scheme matches nothing, so it blocks nothing. An entry in another form, such as `serverName`, is reported and blocks all remote plugin servers.